Under Claude's enterprise-managed authorization, announced in beta on June 18, 2026, an admin authorizes an MCP connector a single time. Access then reaches teams through the groups and roles that already exist in the organization's identity provider (IdP), starting with Okta. When team members open Claude for the first time, the connector is already in place for them.